Before building anything, a newly hired administrator at an architecture firm wants to check from her terminal that her key can read the organization's Claude usage numbers.

A single curl command against the Get Activity Summaries endpoint, in the Claude API's beta organization analytics, does the job. The firm must be on a Claude Enterprise plan, and the key stored in `ANTHROPIC_API_KEY` must have the `read:analytics` scope.

```bash
curl -G https://api.anthropic.com/v1/organizations/analytics/summaries \
    -H 'anthropic-version: 2026-10-21' \
    -H "Authorization: Bearer $ANTHROPIC_API_KEY" \
    -d 'starting_date=2026-09-01'
```

The key is sent as a bearer token in the `Authorization` header. The `anthropic-version` header is optional for this endpoint. Since no `ending_date` is given, the response's `data` array runs from September 1, 2026 through the most recent available day, with one entry for each day.